Samira is documenting her retail company's software systems, and her template has two columns: where processing happens and where data is kept. Since the company switched Claude's processing to American servers, she has typed "United States" in both.

Only the first entry follows from that setting. US-only inference, offered on usage-based Claude Enterprise plans, keeps inference on servers located in the United States, and inference means the model processing that happens when Claude generates a response. Data storage is a separate matter that the setting does not control. Where the organization's data is stored is distinct from where inference runs, so the toggle being on tells Samira nothing about the second column. She can keep "United States" under processing and treat the storage entry as its own question.